# Handover memo: owning our EFS customer-owned storage

You are taking over the storage behind Enterprise Frontier Safeguards (EFS), which is in beta on Claude Platform. Here is what I would want to know on the first day.

**Retiring an Amazon S3 bucket has a fixed order.** Detach it from every workspace, keep it while it drains, delete its External Storage, and remove Anthropic's access last. The External Storage is only Anthropic's record of the bucket in the Admin API, so deleting it leaves the bucket itself standing.

**Don't rush the last step.** Until the External Storage delete has finished, both the bucket and Anthropic's access to it stay. If the delete turns out not to be available to us, the next move is a conversation with our Anthropic account team, held before any access is removed.

**Revoking access cleans nothing out.** After the IAM roles are removed, Sealed Safety Data sits in the S3 bucket until someone on our side deletes it. Where a bucket holds Transcripts and Safety Cases, its lifecycle rules go on expiring those files until we change the rules.

**Used resources belong to this organization.** As soon as one of our workspaces has used a bucket, treat its name, its KMS key and its IAM roles as tied to our organization.

**Google Cloud Storage moves need a conversation first.** Anthropic limits the number of buckets. If our storage is on Google Cloud Storage and a move to a new bucket comes up, talk to the account team before starting.